**Incident write-up: an intermittent integration test against Claude Managed Agents (TypeScript SDK)**

*Summary.* A test uploaded a file, mounted it into a Managed Agents session, sent a greeting and recorded what came back on the session's event stream. It had two defects: one appeared on some runs, the other on every run.

*Defect one: a recording with its beginning missing.* The test sent the kickoff event, which is the first `user.message` that sets the agent working, and only afterward opened the stream. That order creates a race. The agent may process the message and emit its first events before any consumer is attached, and the client misses them. The rule is to open the stream first, every time. The corrected test opens the stream, then sends, then reads:

```ts
const stream = await client.beta.sessions.events.stream(session.id)
await client.beta.sessions.events.send(session.id, {
  events: [{ type: 'user.message', content: [{ type: 'text', text: 'Hello' }] }],
})
for await (const event of stream) { /* ... */ }
```

The `for await` loop comes last, but the `stream()` call has already completed by the time the message goes out.

*Defect two: an assertion that could not pass.* The test expected `session.resources[0].file_id` to equal `uploaded.id`, the value returned by `client.beta.files.upload({ file })`. Those IDs name different files. `uploaded.id` identifies the original upload. Creating the session makes a copy scoped to that session, and the mounted resource carries the copy's own ID:

```ts
// session.resources[0].file_id !== uploaded.id
```

*Actions.* The send was moved below the `stream()` call. The equality assertion was removed, and the test now stores both IDs under separate names so that later steps refer to the intended file.